A folder of inputs that must become a spreadsheet, research scattered over several places, a document to be produced, an action to be taken in a browser: each of these has a defined deliverable and involves a person's files or tools. Work of that shape is better handed off in full and reviewed afterward than talked through in Claude Chat. The mode Anthropic built for this kind of handoff is Claude Cowork.